**Tool reference: the eight tools of Kindora Funder Discovery**

The Claude marketplace listing for the Kindora Funder Discovery plugin names eight tools. They appear in this order:

1. `search_funders`
2. `get_funder_profile`
3. `get_990_summary`
4. `get_foundation_grants`
5. `get_ntee_codes`
6. `get_funder_stats`
7. `list_tools`
8. `health_check`

The names fall into a pattern that makes them easier to remember. One tool begins with `search_`, and it comes first. The next five all begin with `get_`. The last two, `list_tools` and `health_check`, use neither prefix. Three of the eight names contain the word "funder": `search_funders`, `get_funder_profile` and `get_funder_stats`.

These tools belong to a plugin built for nonprofit leaders who want to find funders supporting causes like their own. Kindora Funder Discovery makes that research part of the leader's AI workflow in Claude.

The listing also describes the data that the plugin reaches. By its account, users can search more than 168,000 foundations directly from Claude, analyze giving patterns, and explore millions of grant records. The two quantities count different things: the figure of 168,000+ refers to foundations, while the figure in the millions refers to grant records.